`IMeetingRecordingController` is the Zoom Meeting SDK interface through which a bot starts raw recording in the Zoom plugin's Meeting SDK Bot (Linux) guide. When `onMeetingStatusChanged` reports `MEETING_STATUS_INMEETING`, the bot fetches the controller and returns if it is null. It then calls `CanStartRawRecording()` and `StartRawRecording()`, returning if either result is not `SDKERR_SUCCESS`, and finally subscribes to raw audio and video. Shortened, without the log lines:

```cpp
IMeetingRecordingController* recordCtrl =
    meetingService->GetMeetingRecordingController();
if (!recordCtrl) { return; }

SDKError canRecord = recordCtrl->CanStartRawRecording();
if (canRecord != SDKERR_SUCCESS) { return; }

SDKError err = recordCtrl->StartRawRecording();
if (err != SDKERR_SUCCESS) { return; }

subscribeToRawMedia();
```